The fhir-developer-skill in Anthropic's anthropics/healthcare repository defines the allowed values for two required fields of the FHIR MedicationRequest resource. MedicationRequest.status takes `active | on-hold | cancelled | completed | entered-in-error | stopped | draft | unknown`. MedicationRequest.intent takes `proposal | plan | order | original-order | reflex-order | filler-order | instance-order | option`. The skill is the FHIR development guide of the Claude for Healthcare plugin.